**Q: For plate-reader data I'd expect one CSV row per well rather than one per plate. Does the Bio-Research plugin flatten ASM that way?**

It does. The simplified plate-reader example in the flattening guide of the instrument-data-to-allotrope skill (Anthropic's Bio-Research plugin) converts hierarchical ASM JSON so that each well has its own row. A well entry looks like this:

```json
{"well-location": "A1", "absorbance": {"value": 0.125, "unit": "mAU"}}
```

The field `plate-identifier` maps to `plate_id` and repeats on every row, `well-location` maps to `well_position`, and the absorbance object splits into two columns, `absorbance` and `absorbance_unit`. Three wells on plate `ELISA_001` flatten to:

```csv
plate_id,well_position,absorbance,absorbance_unit
ELISA_001,A1,0.125,mAU
ELISA_001,A2,0.892,mAU
ELISA_001,A3,1.456,mAU
```